**A receipt scanner that insists on one function**

An expense tracking app makes Claude call its receipt-saving function on every request by sending `tool_choice: {"type": "tool", "name": "save_receipt"}`. After a model change, the Claude API returns a 400 `invalid_request_error`:

```text
tool_choice: type "tool" and "any" are not supported for this model.
```

Requiring a tool call this way is known as forced tool use, and some Claude models don't support it. Those models reject both forcing forms, so swapping in `tool_choice: {"type": "any"}` gives the same error. The rejection also happens on the token counting endpoint, which means the app's step that counts tokens before sending needs the same correction.

Models without forced tool use accept two `tool_choice` types: `auto`, which is the default, and `none`. The developer moves both requests to `auto`, asks for `save_receipt` in a `user` message, and checks that Claude calls it.